Before renovating a kitchen, a carpenter named Owen has to agree on cabinet measurements and a price with a homeowner who speaks another language. He plans to put his phone on the counter and let Claude interpret, but a wrong number would mean cutting expensive wood to the wrong size.

Claude's live translation, a beta feature announced in Anthropic's changelog on December 17, 2026, has Claude translate out loud for two people sharing one phone. Anthropic attaches two pieces of advice to it: "Let the other person know Claude is translating, and double-check anything important, since it can make mistakes." For Owen, that means telling the homeowner at the start that Claude is doing the translating. It also means treating the measurements and the price as the important details and confirming them again before he orders materials.